**Q: Okay, I'm running four Claude Code sessions in separate git worktrees and I'm completely lost. I can't tell which tab is which or who's waiting on me. Any habits that help?**

The Claude Code team at Anthropic recommends four:

- Name your worktrees, as in `claude --worktree my_worktree`.
- Set up shell aliases such as `za`, `zb` and `zc` to jump between them.
- Color-code your terminal tabs.
- Enable terminal notifications, so you know when any session needs your attention.

The notifications answer your "who's waiting on me" problem, and the other three help you tell sessions apart and move among them. Many engineers also keep one dedicated "analysis" worktree that they use only for reading logs and running queries.